**Q: What's my way back if the pods of our Helm-based Claude Enterprise MCP tunnel don't come up on the new connect token Secret?**

A: Prepare it before you switch. In your values (`values.yaml`), `tunnel.connectTokenSecret` names the Secret that holds the connect token. Record the name that's there now, replace it with the new Secret's name, and apply the change. Wait until no old pod remains and each new pod is Ready, which means connected to Anthropic.

Should the new pods fail to become Ready, keep the old token, put the recorded name back in `tunnel.connectTokenSecret`, and apply that change. These steps are for installs where you create the token's Secret yourself.